Growers using a crop-advice app have a "think harder" slider, which the developer wired to a fixed thinking allowance on an earlier Claude model. She is now adding current models and wonders what the slider should control.

Claude has two thinking modes. Extended thinking, found on earlier models, is the manual mode set through `budget_tokens`, and it is what the slider has been driving. Adaptive thinking lets the model decide how much to think, steered by the `effort` parameter.

For Claude Haiku 5.5, whose thinking is listed as "Adaptive" and is on by default, the slider should map to `effort`, which defaults to `medium` on the Claude API. Claude Fable 5.2, Claude Opus 5.6, and Claude Sonnet 5.6 carry a different label, "Adaptive (always on)", so an off position on the slider makes no sense for those three.